The scope of an environment in Claude Managed Agents (beta) is the location where an agent's tools and code execute. Two kinds exist: a cloud environment, whose sandbox (isolated workspace) Anthropic runs, and a self-hosted sandbox, which you run on your own infrastructure. An environment is not where the model, the prompt, or the tools are configured. Those three are set on the agent, which is why one agent definition works unchanged with either kind.